`/code-review` in Claude Code, which checks a branch's changes for bugs, hides two kinds of findings by default when it runs below `max` effort on Fable models and Claude Opus 5.5 or later: nits (minor issues) and pre-existing bugs (ones the change leaves as they were). A finding of either kind still appears when Claude marks it as a security problem or a violation of `REVIEW.md`, a repository file the review follows. The default applies in the terminal, from v2.1.347 with `claude -p` and the Agent SDK, and from v2.1.348 in the VS Code extension, the desktop app and cloud sessions.